Whether you pay for a replayed thinking block that failed a preserved-thinking check in the Claude Messages API depends on whether it was dropped or allowed through. Removed blocks cost nothing, regardless of why they were removed. Blocks that fail yet still reach the model, which is possible on Claude Fable 5.1 with `prefix_mismatch_behavior` unset, are charged. Under the `thinking-binding-controls-2026-08-01` beta, `input_transformations` labels the unbilled case `thinking_dropped` and the billed case `thinking_mismatch_allowed`.